Plugins in an organization marketplace that lack their own organization-wide installation setting take their value from the marketplace. That value is `not_available` when it has never been set, and it can hold another preference such as `available`. Personal marketplaces, which belong to members, report `null` instead. The Plugins API for Claude Enterprise organizations exposes the value on the `plugin_marketplace` object as `default_installation_preference`.